**Sorting Secrets into delete and keep after revoking your old CA**

With the old certificate authority (CA) revoked on a Claude Enterprise MCP tunnel where you supplied a CA and its key, each Helm cluster has Secrets to sort. Remove the one whose name you noted from `certificates.caSecret` before changing it, along with spare new Secrets that a repeated step left unused. Leave `mcp-tunnel` and the Secret that `certificates.caSecret` now points to in place. This is the closing step, "Delete the old CA's Secret on Helm."